**Managed authorization combined with Individually**

Managed authorization (beta) is the Claude Enterprise connection method in which members reach a connector automatically through the organization's identity provider. Individually is the method in which they sign in with their own account. When a connector has both turned on, Claude tries managed authorization first. Should that attempt fail, members can still sign in individually, so they aren't locked out of the connector while the identity provider issue gets resolved. Both methods are set through "How members connect" on a custom role's Connectors tab.